**Q: Can I start a Claude Code process early, before I even know which session or folder it will serve? I'm building on the TypeScript Agent SDK.**

Use `prewarm()`. It returns a `SpareProcess`, a handle to a started Claude Code process that isn't bound to a session yet and can be claimed once. `SpareProcess` is alpha and requires TypeScript Agent SDK v0.3.282 or later.

```typescript
interface SpareProcess extends AsyncDisposable {
  claim(params: {
    prompt: string | AsyncIterable<SDKUserMessage>;
    options: ClaimOptions;
  }): Query;
  readonly claimed: Promise<{ cwd: string; sessionId: string; parkedMs?: number; sdkMcpSettled: boolean }>;
  readonly exited: Promise<void>;
  close(): void;
}
```

`claim()` binds the spare to a session in a working directory and sends the first message. `claimed` reports whether Claude Code accepted the claim, `exited` settles when the process exits, and `close()` terminates it. The interface also extends `AsyncDisposable`.